Rashid leads a small platform team and has built a Claude Code plugin full of internal deployment conventions. He wants his engineers to install it easily but has no wish for strangers to find it, and he is searching for some visibility switch to flip.

For a marketplace hosted in git, the repository's permissions already do that job. A marketplace is a `.claude-plugin/marketplace.json` file in a repository that lists plugins, and anyone who can clone the repository can install from it. When the repository is private, the marketplace is private too.

So Rashid keeps the marketplace file in a private repository that his team can clone. The same rule cuts the other way: if he put it in a repository anyone can clone, anyone could install the plugin.